Dmitri's employer spreads its reference material across many subdomains, and he has been adding one Claude Code approval for each of them. A wildcard rule covers them together.

Permission rules for WebFetch, Claude Code's tool for looking things up on web pages, come in three widths. `WebFetch(domain:example.com)` allows one domain. `WebFetch(domain:*.example.com)` allows its subdomains. `WebFetch` or `WebFetch(domain:*)` allows every site, although those two forms aren't identical. Dmitri puts the first two in a settings file:

```json
{
  "permissions": {
    "allow": [
      "WebFetch(domain:example.com)",
      "WebFetch(domain:*.example.com)"
    ]
  }
}
```

A `domain:` allow rule reaches further than fetches. It also lets sandboxed Bash commands, the shell commands Claude Code runs in its sandbox, reach that domain. The exception is when a setting such as the managed `allowManagedDomainsOnly` key makes sandboxing ignore the rule.